**Q: I'm new here and have no idea what's stored in our Timebase Historian. Is there a way to have Claude tell me what's in it?**

Use find-tags, a skill included in the Timebase Historian plugin from the Claude marketplace. It finds datasets and tags in the Timebase Historian, a time series historian, and says what they hold. Datasets contain tags, so find-tags can report which datasets exist and which tags are in a given one. For an individual tag, the skill can tell you what it measures, the units it uses and its latest value.